**Reference card: Foundry models that run only on Anthropic infrastructure**

Claude in Microsoft Foundry offers some models under a single hosting option, hosted on Anthropic, with no version hosted on Azure. The table gives each one's default deployment name, status, and context window on Foundry.

| Model | Default deployment name | Status | Context window |
| --- | --- | --- | --- |
| Claude Fable 5.2 | `claude-fable-5-2` | | 1M tokens |
| Claude Fable 5.1 | `claude-fable-5-1` | | 1M tokens |
| Claude Fable 5 | `claude-fable-5` | | 1M tokens |
| Claude Mythos 5.2 | `claude-mythos-5-2` | Limited availability | 1M tokens |
| Claude Mythos 5.1 | `claude-mythos-5-1` | Limited availability | 1M tokens |
| Claude Mythos 5 | `claude-mythos-5` | Limited availability | 1M tokens |
| Claude Opus 5.6 | `claude-opus-5-6` | | 1M tokens |
| Claude Opus 4.7 | `claude-opus-4-7` | | 1M tokens |
| Claude Opus 4.6 | `claude-opus-4-6` | | 1M tokens |
| Claude Opus 4.5 | `claude-opus-4-5` | Deprecated | 200k tokens |
| Claude Sonnet 4.6 | `claude-sonnet-4-6` | | 1M tokens |

**Context window rule.** Only two models on Foundry have a 200k-token window. One is Claude Opus 4.5, listed above, and the other is Claude Haiku 4.5, which is offered under both hosting options. All other available models have a 1M-token window.

**Mythos access.** Claude Mythos models authenticate with Microsoft Entra ID tokens. Claude Mythos Preview is a research preview, and on Microsoft Foundry it is available to invited customers.

**Finding lifecycle dates.** Anthropic's Model deprecations page defines terms such as Deprecated and Retired, and its dates hold for Microsoft Foundry. When Foundry has a date of its own for a model, the Deprecation history lists it, so check there as well before scheduling a move off Claude Opus 4.5.